**Q: Our improve-and-rerun loop on a Claude app's eval has plateaued, and we want to sort the leftover failures by cause. Can the main session that made all the edits do that from the score summary?**

Give the job to a fresh analyzer subagent, isolated in the same way as the analyzer used in normal rounds of the loop. Its task in this categorization round is to place every remaining failure in the train split (the cases read while iterating, as opposed to the held-out test cases) into a root-cause bucket. A score summary is not enough for that. The subagent reads each failure's transcript far enough to tell which bucket applies: artifact gap, grader disagreement, harness/infra, structural or variance.